Closing an NCR (nonconformance report) in the Claude for Manufacturing Quality Register is the user's decision. For now the user instructs the skill, for example "close NCR-2026-0141". The skill then sets that row's status to `closed`, records who said so and when, and republishes the dashboard. The page itself offers no in-page editing. A close in the register does not close the NCR in the plant's quality system, and the skill is told to say that the NCR itself is closed by whoever owns it.